The self-hosted Claude Managed Agents server stores the results that MCP tools return, up to 8 MiB of a result. MCP tools come from Model Context Protocol servers, which let agents read or update data in services that a team uses. The 8 MiB figure describes storage on your server, and the amount that the model reads can be smaller.